**Q: I'm new to Claude Code and worried that whatever it generates won't look like the rest of our app. Is there a simple way to keep things consistent?**

Point it at a reference. When your prompt names an existing file, test, or pattern to match, Claude Code keeps the new code consistent with what your project already has. For a new page, name a page you already like:

```text
add a settings page that follows the same layout as the profile page
```

The same approach works outside the UI. You can ask Claude Code to study one handler and build another in its style:

```text
look at how the existing webhook handler is implemented to understand the pattern, then build a payments webhook handler the same way
```